**Finding an agent's weak spots**

Weaknesses in a Claude agent come to light through a feedback loop: define criteria for judging it, run it against real scenarios, and keep repeating the tests. Include its prompts and its tool descriptions in what gets tested. No other route to an effective agent is reliable, which is why the Claude Academy course "Claude with Amazon Bedrock" lists continuous evaluation among its four agent qualities.